A crossword app generates clues with `claude-opus-4-8` and checks players' answers with `claude-haiku-5-5`. Its developer pastes response times into a spreadsheet and assumes that proper request timelines would force both jobs onto one special model.

OpenTelemetry (OTel) tracing places no such demand, because it is available on every Claude model. OpenTelemetry is a vendor-neutral standard that most observability platforms support. A trace records one request's full path through a system, and a span is one step in it, such as a model request. The app can keep both models and track latency and token spend in the observability platform it already has.

On the Claude API, the developer sets up SDK tracing, API tracing, or both. With both, a request's SDK and API spans appear in one trace. Claude Code can do the setup from this prompt:

```text
Set up OpenTelemetry tracing with the Claude API and Anthropic SDK
```